**Q: Someone asked me whether Claude is active in a given Slack channel. I have the `slack_channel` JSON open. Which field settles it?**

Possibly none of them. In the Claude Tag API, a beta for Claude Enterprise organizations, a `slack_channel` object's `settings` contains just the values stored on that channel and leaves out anything inherited. Its companion, `sources`, tells you the level that each stored value comes from.

Look at `enabled`. When it's `null`, the channel has no stored choice and inherits whether Claude is on, so `null` can't be read as either yes or no. A channel inherits from its workspace, which in turn inherits from the organization's Slack defaults. To give a reliable answer, read what applies in the channel.